**Reading a digest of Claude's reasoning from a stream**

To show users an account of how the model reasoned, a streaming client of the Claude Messages API looks for `content_block_delta` events such as `{"type": "content_block_delta", "index": 0, "delta": {"type": "thinking_delta", "thinking": "Let me solve this step by step..."}}`. The text is a summary of the thinking. On Claude Opus 5.6 and Claude Sonnet 5.6 it is not delivered live; it comes after the block's thinking ends, and a block may get none. The setting that fills these deltas with summary text is thinking `display: "summarized"`.